**Q: When Claude Desktop shows "Prompt is too long" after a reply with huge tool results, is the session dead?**

Often it can recover. Claude Desktop v6.28899.2 (2026-11-19) improved this for Cowork, Chat and Code in third-party deployments, in the case where one reply's tool results overfilled the context window. Claude compacted the conversation without the largest results and went on, or the next message worked. Try sending another message before you abandon the session.

The improvement didn't cover everything. Scheduled tasks, very large PDFs and some gateways could still end the session.